# Connection Quality in the Zoom Meeting SDK for Windows

Anthropic's knowledge-work-plugins repository on GitHub contains a Zoom plugin under `partner-built/zoom-plugin`, a Claude plugin for planning, building and debugging Zoom integrations. Among its Meeting SDK for Windows examples is one on service quality monitoring. It shows how an app watches video, audio and screen sharing quality during a meeting so that it can detect network issues and tell users when conditions are unstable. The technique applies to apps built with the Default UI and to apps built with a Custom UI.

Quality is expressed as a graded level. Every quality method returns a value of the `ConnectionQuality` enum, which has seven members:

```cpp
enum ConnectionQuality {
    Conn_Quality_Unknown,    // Unknown connection status
    Conn_Quality_Very_Bad,   // Very poor quality
    Conn_Quality_Bad,        // Poor quality
    Conn_Quality_Not_Good,   // Not good quality
    Conn_Quality_Normal,     // Normal quality
    Conn_Quality_Good,       // Good quality
    Conn_Quality_Excellent,  // Excellent quality
};
```

After the unknown status at the top, the remaining six run from worst to best.

An app can obtain these levels in two ways, and they differ in whom they cover. The first is to ask. The meeting service offers `GetVideoConnQuality`, `GetAudioConnQuality` and `GetSharingConnQuality`, and all three describe the local user only. Each takes one boolean: `true` asks about what the local user is sending, and `false` asks about what the local user is receiving.

The second is to listen. A class that implements `IMeetingServiceEvent` can override the callback `onUserNetworkStatusChanged`, which delivers real-time quality updates for all users in the meeting rather than for the local user alone.